**Raising `max_jwt_lifetime_seconds` for extended Entra tokens**

The federation issuer's `max_jwt_lifetime_seconds`, set to `7500` by the Claude Console's Microsoft Entra wizard tile, caps the Entra token lifetime that Anthropic accepts from an Azure Kubernetes Service (AKS) workload. A tenant token-lifetime policy or Continuous Access Evaluation (CAE) can stretch `client_credentials` tokens past their default. Once `exp` minus `iat` goes above 7,500 seconds, Claude API token exchanges return the opaque `401` `authentication_error` with the message `Authentication failed`. To fix it, open the **Issuers** tab of the Workload identity page in the Claude Console, edit the issuer, and raise the value to match the token.